Before changing how her restaurant-supply ordering agent runs tools, a developer lists what the product depends on: approval rules, a spending cap, nightly scheduled runs, webhook notifications, and a sandbox on the company's own machines. She wants to know what would break.

The change is turning on async tools in Claude Managed Agents, a beta that uses the header `managed-agents-2026-04-01`. Async tools are supported with permission policies, session budgets, scheduled deployments, session webhooks and self-hosted sandboxes. They also work with subagents and advisors, workflow runs, defined outcomes, MCP servers, web fetch and OpenTelemetry spans. Feature-specific rules apply.

Two of those rules affect her plan. She has to update the self-hosted sandbox's worker first. She also can't count on session webhooks to report every call, because a call might get no webhook in a session with async tools.